**Q: We have our own search tool on an MCP server. Can Claude Desktop use it for web search instead of searching at our provider?**

Yes, in third-party (3P) deployments. Claude Desktop v20.24353.0 (2027-01-05) added `replacesBuiltinTools.WebSearch` to `managedMcpServers` entries. Name one of that server's tools there, and web search runs through it. The tool must accept the search text as `query`.

Take care if `WebSearch` is listed in `disabledBuiltinTools`. Remove it from that list only for devices that have this version, because older versions would search at your organization's provider. Linux devices also had to be updated before any new setting from the release was deployed.